The Zoom Plugin's Phone troubleshooting guide lists four checks for a Zoom Phone Smart Embed event listener that gets nothing. First, the iframe must be loaded from `https://applications.zoom.us`. Second, the `onZoomPhoneIframeApiReady` sequence has to be respected. Third, the origin checks on `postMessage` need to be correct. Fourth, approved domains should be configured in the Zoom Phone Smart Embed app settings. The Zoom Plugin is a partner-built Claude plugin for planning, building and debugging Zoom integrations.